**Architecture reference: the Caylent Accelerate pipeline**

Caylent Accelerate, the agentic delivery system built by the AWS consultancy Caylent, runs each customer workflow as a pipeline of stages. Every stage is assigned to a specialized Claude agent that is scoped to only the tools it needs.

*Agents*
- Inventory parser
- Dialect translator
- Guardrail validator
- Summary generator

*Orchestrator*
An orchestrator routes work between the agents and selects a model for each task. Haiku takes high-volume parsing, and Sonnet takes synthesis and executive output.

*Order of operations in database modernization*
1. The pipeline parses the full inventory of database objects.
2. Every object is classified by complexity.
3. Dead code is retired before any translation begins.
4. Claude translates the active objects into the target dialect and tests them.
5. The guardrail agent validates each translation before it commits.
6. A summary agent turns the results into a business-ready assessment with time and cost projections.

*Who does what*
The split among scripts, Claude and people is deliberate. "Deterministic scripts handle precision tasks," the Caylent team explained. "Claude handles everything requiring reasoning, judgment, or language, which is most of the work." Caylent's engineers validate edge cases and the final output.

*Where it runs*
All of the work stays inside the customer's AWS account. No data transits to external systems, and no customer data is used for model training. An AWS CloudTrail audit log captures every AI-assisted action.